**Q: How have teachers reacted to Amira's conversations with students?**

A: Enthusiastically, according to Anthropic's case study on Amira Learning, which says teachers have shared feedback about how effectively the Amira AI reading tutor engages with students and adapts to their needs in real time. Ran Liu, Amira's Chief AI Scientist, put it this way: "Teachers are amazed that Amira can understand and respond to their students appropriately. It makes students feel heard and provides excellent modeling of responses." The account of teachers' reactions comes through Amira rather than from teachers quoted directly.